**Q: I remember `claude plugin update` needing `--scope project` for project plugins. Still true? Which scopes does it accept?**

That was the case before Claude Code v2.1.281, when omitting `--scope` meant `user` and a plugin installed only at project or local scope failed with `Plugin "<name>" is not installed at scope user`. On those versions, pass the flag.

From v2.1.281 the scope is auto-detected: the command updates the plugin at the most specific scope it's installed at for your current project, checking local, project, user, then managed. To choose explicitly, `-s, --scope <scope>` takes `user`, `project`, `local`, or `managed`:

```bash
claude plugin update formatter@my-marketplace --scope managed
```

`managed` is the one scope you can update but not install to.